**Questions from an equity analyst about the Cowork financial services plugins**

*What does the equity research plugin do?*
It is an add-on in Anthropic's open-source financial services plugin set for Cowork, a mode of the Claude Desktop app. It writes earnings updates and initiating coverage reports. It also tracks catalysts and screens for new ideas. Install the financial analysis core plugin before it.

*A company I cover just reported. What do I type?*
Use the `/earnings [company] [quarter]` Skill, which generates a post-earnings update report. A Skill is a packaged workflow that you can invoke in a Cowork session. This one takes both a company and a quarter. With a fictional company, the call looks like this:

```
/earnings Northwind Foods Q3
```

*How do I get a valuation?*
Two Skills from the plugin set address it, and each takes a company. `/dcf [company]` builds a discounted cash flow (DCF) valuation model, and `/comps [company]` runs a comparable company analysis.

```
/dcf Northwind Foods
/comps Northwind Foods
```

*My team relies on LSEG and S&P Global. Is there anything specific to them?*
Yes. Both companies have built partner plugins that are included in the same repository as the core and add-on plugins, `https://github.com/anthropics/financial-services`. Those plugins bring LSEG's and S&P Global's financial data and analytics directly into Cowork.

*Can I act on the report or the model as soon as Claude produces it?*
No. AI-generated financial analysis should always be reviewed by a qualified professional before being used in decision-making.